**Questions and answers: running the Claude Cookbook moderation notebook beyond ads**

*Which kinds of content does "Content policy enforcement with Claude" cover?*
Three synthetic domains ship with the Python notebook. `ad_creatives` is the main example. `ugc` handles community comments and reviews (harassment, PII, spam, surface-scoped profanity), and `product_listings` handles third-party marketplace listings (counterfeit signals, medical claims, off-platform payment, seller-tier and regional rules).

*Can those rules be reused as a real policy?*
No. They are invented to show the pattern and are not compliance guidance.

*What takes one submission from policy to verdict?*
`compile_policies(dom["policies"], dom["schema"], dom["context"])` returns the rule document `doc` and the attempts. `validate_document(doc, dom["schema"], dom["context"])` should come back empty. For a sample `s`, the remaining calls are:

```python
f = extract_fields(s["submission"], dom["schema"], doc.get("derived_fields", {}))
v = evaluate(doc["rules"], f, s["context"])
print(v.explain())
```

*Is the policy compiled on every run?*
It is not. Compiled rulesets are saved as `evaluation/compiled/<name>.json` and loaded on re-runs. For `ad_creatives` the notebook uses its hand-written golden ruleset.

*How is accuracy checked?*
Against labeled examples in each domain's `samples.jsonl`, where every submission, with or without a creative image, has an expected decision. After extraction and evaluation, a sample counts as correct when `v.decision == s["expected"]`. The output line also names the rules that fired, gathered with `r.rule_id for r in v.fired`.

*Why does the evaluation show only two rows per domain?*
Two samples per domain is the default, chosen to keep execution cheap. All 22 samples run when the environment has `RUN_FULL_EVAL=1`, and `evaluation/run_eval.py` produces the full table as well.